Setting `allowed_callers` to `["direct"]`, or omitting the field, keeps a Claude API tool direct-only. This is one workaround for a custom tool whose `input_schema` has a recursive `$ref` (a reference cycle), since such a tool cannot be enabled for programmatic tool calling, where Claude calls tools from code using `code_execution_20260120` or later.

```json
"allowed_callers": ["direct"]
```

Other tools in the same request can still use programmatic calling.